**We built on Claude Mythos 5.1 a while back, and I've been telling my team it's the latest Mythos release. Still true?**

That's out of date. The current Mythos model is Claude Mythos 5.2, so Claude Mythos 5.1 is no longer the newest in the family. Anthropic publishes migration guidance that explains what changes when you move from Claude Mythos 5.1 to Claude Mythos 5.2, and that is the place to begin planning an upgrade. Being superseded doesn't mean being retired, though: Claude Mythos 5.1 still has the status Active (verification required), and its retirement will come no sooner than September 1, 2027.